**"Does it matter how we connect?"**

At a game studio, the technical director, Lena, assumed that hooking Claude Code up to Claude was a single switch. Her finance partner then asked which invoice it would land on, and she realized she had a choice to make.

Claude Code reaches Claude through an API provider, and an organization can pick from five: Claude for Teams / Enterprise, Claude Console, Amazon Bedrock, Google Cloud's Agent Platform, or Microsoft Foundry.

The pick matters in four ways. It determines billing, it determines how developers authenticate, it decides which compliance posture the organization inherits, and it changes which Claude Code features developers can use. Lena should therefore settle the provider first, before planning policy delivery. Anthropic's enterprise deployment overview compares the providers on billing, regions, and authentication, and the Authentication page holds each provider's auth setup.